**Q: I was taught that every open tool call needs a result from the client. Does that hold for threads that died while I was offline?**

Not always. When you reconnect to a Claude Managed Agents session with async tools (beta, header `managed-agents-2026-04-01`), two thread states take calls off your pending list. A `terminated` thread accepts no further input, so drop its calls. An idle thread whose latest `session.thread_status_idle` event has `retries_exhausted` also needs no answers, because the server closes those calls when the thread next runs.

To connect that idle event to its thread, match on `session_thread_id`. The field is `sessionThreadId` in Java, `sessionThreadID` in PHP, and `SessionThreadID` in C# and Go.